**`report_page_too_large` error**

`report_page_too_large` is an HTTP 400 error code in the Claude API's beta Organization API. It appears when the requested page of a report has more usage than one page can hold. The remedy is to send a lower `limit` and page through the rest of the report. The accompanying details object looks like this:

```
details: BetaReportPageTooLargeErrorDetails
  error_code: "report_page_too_large"
```